**Get Agent on Claude Platform on AWS**

On Claude Platform on AWS, Get Agent, the beta Managed Agents endpoint that retrieves an agent by ID, is served from `aws-external-anthropic.$AWS_REGION.api.aws`. The request is signed with SigV4, and it adds a session token header and a workspace ID header.

```bash
curl https://aws-external-anthropic.$AWS_REGION.api.aws/v1/agents/$AGENT_ID \
    -H 'anthropic-version: 2026-10-21' \
    -H 'anthropic-beta: managed-agents-2026-04-01' \
    --aws-sigv4 "aws:amz:$AWS_REGION:aws-external-anthropic" \
    --user "$AWS_ACCESS_KEY_ID:$AWS_SECRET_ACCESS_KEY" \
    -H "x-amz-security-token: $AWS_SESSION_TOKEN" \
    -H "anthropic-workspace-id: $ANTHROPIC_AWS_WORKSPACE_ID"
```